Code Review, Anthropic's review feature for Claude Team and Enterprise organizations, can be tuned one repository at a time. The setting is called the review level, and it has three options: Quick, Standard and Deep. Standard is the default. Admins make the choice, using the Review level menu that appears in the Code Review settings for a given repository.